Access to Enterprise Frontier Safeguards (EFS, in beta) is granted at the organization level on Claude Platform on AWS. Getting it turns on the Compliance API for the organization, but it doesn't turn EFS on for any workspace. You can't undo this step yourself. To have the organization's access removed, contact your Anthropic account team.